# The access.json file of the Telegram plugin for Claude Code

The Telegram plugin for Claude Code, installed as `telegram@claude-plugins-official`, connects a Telegram bot to a Claude Code session through an MCP server. A Telegram bot is publicly addressable, so the plugin needs rules about who gets through and how replies go out. Those rules live in one file, `~/.claude/channels/telegram/access.json`.

The file does not have to exist. When it is absent, the plugin acts as though the policy were `pairing` and every list were empty. The first direct message (DM) to the bot therefore triggers pairing: the bot answers with a 6-character code and drops the message, and the code is approved from the session with `/telegram:access pair <code>`.

Eight top-level keys make up the configuration. Four concern access and triggering: `dmPolicy`, `allowFrom`, `groups` and `mentionPatterns`. The other four concern delivery: `ackReaction`, `replyToMode`, `textChunkLimit` and `chunkMode`.

Two keys govern direct messages together. The top-level `allowFrom` is an array of numeric Telegram user IDs, each written as a string, naming the people allowed to DM the bot. `dmPolicy` decides how to handle a DM from anyone missing from that array, and `"pairing"` is one of its values.

Group chats are handled by `groups`, an object that lists the groups in which the bot is active. Each key is a supergroup ID, and each entry holds `requireMention` and its own `allowFrom`. An empty object makes the bot DM-only, as in these three keys:

```json
{
  "dmPolicy": "pairing",
  "allowFrom": ["412587349"],
  "groups": {}
}
```

Under this configuration user `412587349` can message the bot directly, other senders receive a pairing code, and the bot is active in no group.